**Incident review: a failed first launch on Claude Platform on AWS**

*Summary.* A team pointed a new service at Claude Platform on AWS, where Anthropic runs inference and AWS handles authentication. Two setup gaps blocked traffic in succession.

*First failure.* Every request came back with "Outbound web identity federation is disabled for your account", the most common setup error on this platform. The gateway calls `sts:GetWebIdentityToken` on the server side to mint a JWT, a signed token that it forwards to Anthropic. AWS leaves this STS capability off by default on all accounts. An administrator switched it on, which is needed once per account, and confirmed the result:

```bash
aws iam enable-outbound-web-identity-federation
aws iam get-outbound-web-identity-federation-info
```

The second command verified the setting and returned the account's issuer URL. A teammate later reran the first command and saw `[ERROR] (FeatureEnabled) ... already enabled`, which only means that the setting is on.

*Second failure.* Requests then returned a 403 `permission_error` naming `sts:TagGetWebIdentityToken`. The service's role held `aws-external-anthropic:CreateInference` on the workspace but lacked the STS permissions. The fix was to grant both `sts:GetWebIdentityToken` and `sts:TagGetWebIdentityToken` to the IAM principal named in the message.

*False alarm.* The Claude Console showed no usage right after the first successful call. That data can lag by a few minutes, and it appeared without any action.

*Follow-up.* The launch checklist now requires five items before any call: an active AWS account subscribed to Claude Platform on AWS, an installed and configured AWS CLI, outbound web identity federation enabled, the workspace ID, and the IAM permissions needed to call the API.